**Lookups succeed but changes fail with 400 in Claude Enterprise**

A script may list members without trouble and then fail as soon as it alters one. Reads through the Admin API work no matter how single sign-on is configured, whereas writes depend on what the identity provider controls. A 400 on `DELETE /v1/organizations/users/{user_id}` is what you get when the provider manages membership, which is SCIM provisioning. Changing a member's role is rejected the same way when the provider manages roles, as it does under advanced SSO or advanced SCIM provisioning.